A "governed backbone" for sales and response workflows is how Loopio describes the role its platform can play once it becomes a native part of a team's AI tech stack. That framing appears in the Claude Marketplace listing for the Loopio plugin, which connects Claude to Loopio's AI-powered RFP (request for proposal) and proposal response platform, including its content Library and Projects.